**I only sent back names the API gave me last month. Why is one checked as new?**

*Nothing in my Claude Tag Bundle request was typed by hand.*

The comparison is against today's read, not last month's. Update Bundle Repositories treats an entry as added when a current read doesn't return it in the same list. A name that only an earlier read returned qualifies, and so does narrowing `acme/*` to `acme/api`.

Added entries face extra checks. Each must be in a connected GitHub organization, which on github.com means one that has Claude's GitHub App installed and is connected in claude.ai. If the entry names one repository, the GitHub App must also reach it. These rules belong to the Claude Tag API, a beta that only Claude Enterprise organizations can use.